**The `content` of a form elicitation answer from Claude chat**

`content` carries the person's answers when a Model Context Protocol (MCP) server asks for input with an elicitation form on specification version 2026-07-28. In a Claude chat conversation, an empty optional field can be left out of `content`. A text field whose default the person cleared can come back as an empty string, and an unticked checkbox can come back `false`. Servers should treat both `false` and a missing boolean as no. A boolean field shouldn't go in `required`, because Claude doesn't treat it the same way everywhere.